A tools engineer at a robotics startup wants three things to happen whenever a session finishes on her machines: leftover edits pushed to a branch, logs archived, and a notice sent to the team's dashboard. She has been considering a cron job that guesses when sessions end.

A Claude Code self-hosted environment (public beta, Team and Enterprise plans) offers the `post-session` lifecycle hook for this. Lifecycle hooks are executable files with well-known names that run on the runner, around the session, from the directory passed to `--hooks-dir <path>` or `SELF_HOSTED_RUNNER_HOOKS_DIR`.

The `post-session` hook runs after the Claude Code child process has exited and before the runner tears the workspace down, so the working trees are still there. Its typical uses match her list: pushing a snapshot branch of uncommitted changes, archiving logs, and emitting a session-ended event to your own systems.